**So I'm building an assistant with the Claude Agent SDK, and it has to talk to some outside systems of ours. I'd also like users to come back later and pick up where they stopped. Does the SDK help with either?**

It handles both. To reach outside systems, the Claude Agent SDK supports MCP, the Model Context Protocol, which is how you connect external tools and data sources to the agent. For continuity, it has sessions. A session maintains context from one exchange to the next, and later on you can either resume it or fork it. Resuming is the feature that matches your "pick up where they stopped" requirement. Both MCP and sessions are Claude Code capabilities exposed in the SDK, which you program from Python or TypeScript.